**Example: a PreModelSwitch hook that asks for confirmation**

A PreModelSwitch hook in Claude Code v2.1.251 or later runs before a requested model switch. To have the user confirm, it returns `permissionDecision` set to `"ask"` with the prompt text in `permissionDecisionReason`. The token count quoted here is drawn from the `context_tokens` input field, which holds the tokens the next request re-sends. Only `/model` in an interactive session can show the prompt; other surfaces treat `"ask"` as a refusal.

```json
{
  "hookSpecificOutput": {
    "hookEventName": "PreModelSwitch",
    "permissionDecision": "ask",
    "permissionDecisionReason": "Switching now re-sends about 180k tokens to the new model. Continue?"
  }
}
```